**OAuth 2.1 sign-in over remote HTTPS**

OAuth 2.1 is the authentication method, and it works by having the user sign in with a TestDino account, which must have workspace access with a project. Traffic travels as remote MCP over HTTPS to `mcp.testdino.com`, and any client will do as long as it is MCP-compatible. These are the conditions in the Compatibility table of the TestDino Plugins README for using the TestDino MCP server.